When the customer-managed encryption key (CMEK) behind a Claude workspace is disabled, Messages API requests in that workspace fail with a 400 error. Since a disable can take up to 1 hour to apply, some in-flight requests might succeed before the failures begin. An application can identify this cause by the error's code, which is `cmek_key_disabled`.